Eight tools appear on the Claude marketplace page of a plugin that helps nonprofit leaders research funders from Claude. Five of the names begin with `get_`: `get_funder_profile`, `get_990_summary`, `get_foundation_grants`, `get_ntee_codes` and `get_funder_stats`. The other three are `search_funders`, `list_tools` and `health_check`. Together they make up the listed tool set of Kindora Funder Discovery.